**Q: Besides name and tone, can I give my Claude enterprise bot standing do's and don'ts? What would they look like?**

A role prompt, the prompt that casts Claude as a particular assistant, can include explicit rules for interaction. Anthropic's example for AcmeBot, the assistant of a company called AcmeTechCo, has three:

```text
Your rules for interaction are:
    - Always reference AcmeTechCo standards or industry best practices
    - If unsure, ask for clarification before proceeding
    - Never disclose confidential AcmeTechCo information.
```

Each one is a different kind of instruction. The first states something to do always, the second says how to act when uncertain, and the third names something never to do. In that example the rules sit in the user turn, after the end user's query, while the system prompt defines AcmeBot's role and tone.